**I assumed the Anthropic SDK's browser toolset blocks risky URLs out of the box. Is there a default blocklist I can lean on?**

No, that assumption is wrong. The beta browser toolset in the Python and TypeScript SDKs runs the checks that you configure, and a URL policy is one of them. A URL policy is the check the SDK applies to `navigate`, the member tool Claude uses to open pages. If you haven't written one, the SDK doesn't check any URL.

Running without a policy is acceptable only on a throwaway browser. For any other browser, write the URL policy first, and only then run your driver, the code that operates the browser for Claude.